**Writing a settings check for a log-reading agent on the Claude API**

A small Python check can catch bad settings before an agent sends a request. This one encodes three Claude Platform releases from July and August 2025. The labels and the `settings` dictionary belong to the application and are not API model IDs or request bodies.

```python
RETIRED_JULY_21_2025 = {"Claude 2.0", "Claude 2.1", "Claude Sonnet 3"}

def check(settings):
    problems = []
    label = settings["model_label"]
    if label in RETIRED_JULY_21_2025:
        problems.append("retired model")
    if label == "Claude Opus 4.1" and {"temperature", "top_p"} <= settings.keys():
        problems.append("set temperature or top_p, not both")
    if "max_characters" in settings and settings.get("editor") != "text_editor_20250728":
        problems.append("max_characters was added in text_editor_20250728")
    return problems
```

The first rule reflects July 21, 2025, the day Claude 2.0, Claude 2.1, and Claude Sonnet 3 were retired. All requests to them returned errors afterward. The set covers that date only, so it is not a complete list of retirements.

Sampling is the subject of the second rule. Claude Opus 4.1, the incremental update to Claude Opus 4 released on August 5, 2025, allowed one of `temperature` and `top_p` per request. Supplying either alone passes the check.

The last rule concerns the text editor tool. Version `text_editor_20250728` shipped on July 28, 2025, corrected some problems found in previous versions, and introduced `max_characters` to control the truncation length for views of large files. Because the parameter was optional, the check never complains about its absence. It only flags the setting when the agent is configured with another editor version.